**`autoUpdate` in a Claude Code marketplace entry**

`autoUpdate` is a field on an entry under `extraKnownMarketplaces`, the Claude Code setting that registers a plugin marketplace. With `true`, Claude Code keeps refreshing the marketplace and its plugins in the background. With `false`, that background refreshing is off. The field sits next to the entry's `source` object:

```json
{
  "extraKnownMarketplaces": {
    "your-marketplace": {
      "source": { "source": "github", "repo": "your-org/your-marketplace" },
      "autoUpdate": true
    }
  }
}
```